**Q: I sent a Claude Code chat to the background, came back later, and it says there's no saved transcript. Did I lose my whole conversation?**

The full message addresses that worry:

```text
This session has no saved transcript — it was stopped before its first response finished. If it was backgrounded from another conversation, that one is still intact; `claude respawn <id>` starts this one fresh.
```

It appears when you attach to a session that you moved to the background with `←` or `/background` and that stopped before running a turn of its own. Claude Code couldn't find the conversation you moved it from, so this session has nothing to resume. As the message notes, if the session was backgrounded from another conversation, that conversation is still intact.